A Claude Code session might still load `code.claude.com` even though none of your Claude Tag bundles lists it. That happens because certain hosts need no bundle behind a self-hosted Agent Proxy, among them the Anthropic hosts allowed by default. Absence from bundles is not a block for such hosts. To shut out a default Anthropic host, add it to a bundle as a blocked domain, which covers sessions the bundle applies to, or write a request hook, which covers sessions with or without a bundle.